**400 error when disabling or budgeting thinking on Claude Opus 5.6**

*Moved to Claude Opus 5.6 on the Claude API. Setting thinking to `disabled` gave me a 400, so I tried `budget_tokens` and got another 400. What am I doing wrong?*

Both settings are rejected on that model. Claude Opus 5.6, Claude Sonnet 5.6 and Claude Opus 5.5 accept only adaptive thinking, so `disabled` and `budget_tokens` each return a 400 error. Either send the adaptive type explicitly or drop the `thinking` parameter, which also yields adaptive thinking on these three models. The explicit version in the Python SDK:

```python
with client.messages.stream(
    model="claude-opus-5-6",
    max_tokens=64000,
    thinking={"type": "adaptive"},
    messages=[{"role": "user", "content": "Analyze this problem"}]
) as stream:
    message = stream.get_final_message()
```